**Is there a Claude plugin for looking at the data in my Rails app's database? I only want to read from it, not change anything.**

Yes. Rails Query is a plugin listed in the Claude marketplace, made by Lewis Buckley, and it fits that case. It runs database queries against a Ruby on Rails app's database, and those queries are read-only, so they retrieve data rather than modify it. The plugin does this through the `rails query` command.

Check your framework version first: Rails Query is described as working with Ruby on Rails 8.2+ apps, meaning version 8.2 or later. If your app is on an older Rails release, it falls outside the range that the plugin's marketplace listing states.